Admin permissions are one part of a custom role in a Claude Enterprise plan organization, and they are configured on the Permissions tab of the role editor. They open specific administrative areas, such as billing or privacy, to a member without making that person an Owner. These permissions take effect only for members whose role is set to "Custom." A member who holds the User, Admin, Owner, or Primary Owner role is unaffected and keeps the access that the built-in role grants.